**Q: I don't have an embeddings API key. Does that block me from trying vector search in the MongoDB Atlas cookbook for Claude Managed Agents?**

It doesn't. The seed fixture, meaning the example data, ships with precomputed embeddings, so the notebook runs without an embeddings provider. A provider is optional and enables the live-embedding and reranker paths. To use one, set either of these environment variables:

- `MDB_ATLAS_API_KEY` for the MongoDB Atlas AI endpoint, which serves both `/v1/embeddings` and `/v1/rerank`.
- `VOYAGE_API_KEY` for the `voyageai` SDK.

One key is enough. The reranker has its own switch: set `ENABLE_RERANK=1` to add reranking as a second stage.